**Decision guide: can a project use Claude Managed Agents and the Console agent builder?**

Four questions cover availability and data handling before any agent is built in the Claude Console's visual agent builder.

**Is beta status acceptable?** Managed Agents is a beta offering on both platforms that carry it, the Claude API and Claude Platform on AWS. The Console agent builder has beta status for every model. Requests need the beta header `managed-agents-2026-04-01`.

**Is the intended model supported?** The builder works with these models:

- Fable: claude-fable-5-2, claude-fable-5-1, claude-fable-5
- Mythos: claude-mythos-5-2, claude-mythos-5-1, claude-mythos-5, claude-mythos-preview
- Opus: claude-opus-5-6, claude-opus-5-5, claude-opus-5, claude-opus-4-8, claude-opus-4-7, claude-opus-4-6, claude-opus-4-5-20251101
- Sonnet: claude-sonnet-5-6, claude-sonnet-5-5, claude-sonnet-5, claude-sonnet-4-6
- Haiku: claude-haiku-5-5, claude-haiku-4-5-20251001

**Does zero data retention (ZDR) apply?** In general it does not. Managed Agents is ineligible for ZDR, with a single exception for self-hosted Managed Agents under Legacy ZDR. A session is a stateful resource, and its transcript is kept until you delete it. This covers the `/v1/agents`, `/v1/sessions` and `/v1/environments` endpoints.

**Is HIPAA eligibility available?** No. Managed Agents is not HIPAA eligible, and that holds across every one of its sub-features.